**Memo to the writer of our integration's technical overview**

Your draft describes the Claude web fetch tool, which retrieves webpages and PDFs for the model, in a single sentence: "Web fetch is eligible for zero data retention." Please expand it with four points so that it is accurate.

First, add the model condition. The zero data retention (ZDR) status is indeed "Eligible", but restrictions apply to Covered Models.

Second, distinguish the tool versions. Starting with `web_fetch_20260209`, and continuing through `web_fetch_20260309` and `web_fetch_20260318`, the tool uses dynamic filtering, where Claude writes and runs code to pare down fetched content before it reaches the context window. For that reason these versions are, by default, not eligible for Legacy ZDR or EFS ZDR. A developer disables the filtering by adding `"allowed_callers": ["direct"]` to the tool. The oldest version, `web_fetch_20250910`, performs basic fetches and is not among those excluded by default.

Third, say where the retrieved material goes. Fetched web content is delivered in the API response.

Fourth, mention the other end of the connection. Every fetched page has a publisher, and that publisher might retain request data according to its own policies. Fetched URLs and request metadata are examples of such data. The tool's ZDR eligibility does not reach these sites, so the overview should not imply that a fetch leaves no record anywhere.